**Design note: graceful shutdown for the self-hosted orchestrator**

*Context.* Claude Code self-hosted environments are in public beta on Team and Enterprise plans. Our orchestrator polls for spawn requests and runs the `spawn-runner` hook to start on-demand runners. Restarts should not cut hooks off.

*Behavior without a drain period.* On `SIGTERM` or `SIGINT`, each running hook gets `SIGTERM` at once, and Anthropic is not informed. A session whose runner was never started can stay queued until Anthropic requests it again once `--expected-spawn-seconds` has passed. The default is 120 seconds.

*Decision.* Start the orchestrator with `--shutdown-drain-sec`, which on `SIGTERM` allows running hooks up to the given number of seconds:

```bash
claude self-hosted-runner orchestrator \
  --environment-secret-file /etc/claude/environment-secret \
  --hooks-dir /etc/claude/hooks \
  --shutdown-drain-sec 70
```

*Prerequisite.* Claude Code v2.1.299 or later is required. An older binary exits at startup with `error: unknown flag --shutdown-drain-sec`.

*Resulting sequence.* The orchestrator exits as soon as the poll it already sent and all hooks have finished. If the 70 seconds run out first, the remaining hooks receive `SIGTERM` and the orchestrator exits. A second `SIGTERM`, or any `SIGINT`, has the same effect without waiting, so the supervisor sends exactly one `SIGTERM`.

*Verification.* The line containing `[runner:orchestrator] stop summary:` counts hooks and spawn requests by how each ended. On v2.1.318 or later, a request after a restart can carry the spawn reason `hook_failed`. To interpret it, find the session's last `[runner:orchestrator] nack session=` or `stop: handing back session=` line before that request. The spawn error follows the `reason=` value and can span several lines. A `handing back session=` line means the orchestrator was stopping and skipped the hook, so the hook needs no fix.